Permitting one specific hostname is the recommended way to let a restricted Claude Managed Agents environment reach a tunneled MCP server, with **Allow MCP servers** left unchecked. This matters only if the Claude Console shows a warning below the **Environment** field that MCP servers are blocked. The hostname comes from the **Resolves to** line, for instance `wiki.abcd1234.tunnel.anthropic.com`. Click **Edit environment**, find **Networking**, enter the host in **Allowed hosts**, and save. MCP tunnels on Claude Platform are in research preview.